**Wrapper scripts and Claude Code v2.1.345**

Wrapper scripts for Claude Code or `git` on self-hosted runners (public beta, Team and Enterprise plans) need review before an update to v2.1.345 or later. A wrapper should forward every argument you don't block on purpose and every environment variable except your own secrets. If sessions use your own API key or an LLM gateway, keep the Claude Code wrapper's list of variables instead, and add `CLAUDE_CODE_IGNORE_PERSISTED_TRUST` along with the variables named in the v2.1.339 and v2.1.341 changelog entries. Also update any copy of Claude Code that the wrapper starts.